Nadia, a product manager, asks Claude in a Slack thread to pull together notes from a long discussion. Claude adds a reaction to her message, and then no answer shows up. She starts to wonder whether the request got lost and whether she should post it again.

In Claude Tag, the product that answers `@Claude` in Slack, a reaction without a reply usually means Claude is still working, not that the message was dropped. The same holds for a working indicator under the thread. In a direct message, that indicator takes the form of an "is thinking…" line.

Nadia can confirm this without disturbing the task by sending `@Claude !status` in the same thread. Claude then reports, in a note only she can see, whether it is still working and for how long.